**An agent asks for `run_tests`: what the client sees**

When a Claude Managed Agents agent invokes a custom tool such as `run_tests`, the client learns the tool's name and its input, for example a `test_path`, from the session's event stream. Seeing the request is not enough reason to execute it; the permission evaluated for that call determines whether the client runs it. All of this arrives in one event of type `agent.custom_tool_use`, read in Python as `name`, `input` and `evaluated_permission`.

```python
for event in stream:
    if event.type == "agent.custom_tool_use" and event.evaluated_permission == "allow":
        output = call_tool(event.name, event.input)  # call_tool is your own function
```